Hana, a frontend lead, is glad to have broken builds repaired on her GitHub pull requests, but she wants to answer human reviewers in her own words. PR Steward, the Claude Code agent that works on pull requests you open, has toggles for this.

1. Open **PR Steward** in **Settings > Code** on claude.ai.
2. For **How much should Steward do on its own?**, select **Customize**.
3. Turn off each toggle for work that PR Steward shouldn't do.

Every toggle is on until you turn it off:

* **Failing CI and merge conflicts**
* **Findings from Code Review and other review bots**
* **Reviewer comments**, with **Reply and resolve threads** under it, which needs **Reviewer comments** on
* **Include your draft PRs**

Hana turns off **Reviewer comments**. A repository's `.claude/skills/steward/SKILL.md` file can say something else. **Customize** also makes PR Steward follow each repository's setting for when to start.